**Timeline of Step 2b in one conversation**

This sequence follows Step 2b (Portfolio Analytics) of the portfolio-rebalance-review skill, part of Anthropic's Claude for Financial Advisors plugin, when no portfolio is yet saved for the household.

*Security search.* Claude sends every position to the analytics platform's security search in one batched call. Positions returned as `unique` go forward by CUSIP. Any returned as `ambiguous` or `none` wait for the advisor to name a proxy or exclude them explicitly; the total is visibly adjusted down and the adjusted figure is recorded in the Data Note.

*The request.* With the search back, Claude asks whether it may save the holdings, then ends its turn. The request is unnecessary if agreement already exists in the advisor's own words in this conversation, for instance given the same way during /pre-meeting, or volunteered with a phrase like "save whatever Advisor Center needs". Picking the new-save option from a list of candidate portfolios also counts, as does accepting Step 6's comparison offer.

*After a yes.* Claude saves the portfolio and runs the allocation, risk, scenario and fund-health reads. The risk read is benchmarked against the closest model from the allocation read, which yields tracking error and the active contribution behind it.

*After a no.* The review proceeds without analytics, and the question is not repeated in this conversation, in this skill or the other one.

*A change of mind.* Step 6's close has explained in chat that the analytics depend on a saved portfolio. If the advisor then says yes, asks for the analytics or asks for the comparison, that is agreement. Claude saves, runs the reads and adds them to the file it has already written.